**Q: How does my client find out that an MCP event subscription was terminated? We use all three delivery modes.**

Each mode in the MCP Events extension (SEP-3415, created 2026-10-05) has its own transport for the termination signal, which a server sends when access is revoked or the event type is removed or changed incompatibly.

- **Push** (the long-lived `events/stream` request): a `notifications/events/terminated` notification arrives on the stream.
- **Poll** (request/response with `events/poll`): the next `events/poll` request receives a JSON-RPC error response.
- **Webhook** (a callback registered with `events/subscribe`): the server POSTs a signed `{"type":"terminated",...}` envelope to the callback URL.

A polling client therefore learns of the termination when it next polls. The nested `error` object has the same shape in all three modes.